Seeing the price before paying is part of how contact reveals work when Claude uses the Lusha plugin: each reveal draws on Lusha credits, and the user is shown the cost first. Two outreach actions fall outside the plugin's scope. As the Claude marketplace listing puts it, "Lusha does not send messages or add anyone to sequences."